A biotech lab's research engineer needs Claude to reach a public dataset mirror by Friday. Her allow rule keeps being refused, so she begins writing a loop to find whatever blocks the mirror and delete it programmatically.

The loop won't solve it. Her request to the Claude Tag API concerned a domain entry, a Bundle's rule for allowing or blocking hosts, and it failed with `400` and `credential_host_restricted`. On a domain entry request, that code means the blocking entry is one that the API can't change. Her options are these:

1. Drop the mirror's host from the request.
2. If the host is needed, change the block entry in claude.ai.
3. If the block entry isn't listed in claude.ai, ask the organization's Anthropic account team.

The Claude Tag API is a beta, available to Claude Enterprise organizations only, and is called with `anthropic-beta: experimental-claude-tag-2026-10-21`.